**Remove Workspace From Service Account and an explicit default-workspace row**

Remove Workspace From Service Account, in the Claude API's beta organization API, handles the default workspace in a special way. If the service account has an explicit membership row for the default workspace, `DELETE /v1/organizations/service_accounts/{service_account_id}/workspaces/{workspace_id}` deletes that row and the service account reverts to the implicit `workspace_user` membership. The service account is not removed from the default workspace by the call.